**My `docker-compose.yaml` has no `setup` service anymore. Where does the proxy address go?**

*We removed it to use our own server certificate for the Claude Enterprise MCP tunnel.*

In that case you skip `setup` and edit only `tunnel-client`, adding the line under the `environment` key that it already has:

```yaml
HTTPS_PROXY: http://proxy.example.corp:3128
```

Installs that still have the `setup` service need the same line in both services. For `setup`, add an `environment` key first and put the line under it. Replace the sample address with your forward proxy's, keeping `http://` at the start.